**Q: After Claude Code edited a Windows-1252 file, some characters turned into replacement symbols. A colleague says Claude Code refuses those edits. Who's right?**

Both of you may be, depending on the version. Before Claude Code v2.1.296, the Edit and NotebookEdit tools applied edits to files that weren't valid UTF-8 and saved each byte they couldn't decode as the replacement character `U+FFFD`. Before v2.1.299, the Write tool could also replace such a file and save it as UTF-8.

If you're on one of those versions, update Claude Code. From v2.1.299 on, all three tools refuse the change with `File is not valid UTF-8` and leave the file untouched.